Having pushed new managed settings to the firmware team's computers, Beatriz wants proof that they work before she closes the ticket. The team needs API keys, so she named the company's Enterprise Admin Console organization in `allowedAdminConsoleOrgUUIDs`.

Claude Code's `/status` command confirms the setup. Beatriz asks a developer on one of these computers to sign in and then run it in Claude Code:

```
/status
```

The **Setting sources** row should include `Enterprise managed settings (remote)`.

If the entry is missing, she has several things to check. The computer needs Claude Code 2.1.336 or later, since earlier versions ignore the setting and the console. `forceLoginOrgUUID` must be removed, because Claude Code ignores the list while it's set. The list must also hold the **Organization ID** from **Organization settings > Organization and access**, not the **Parent organization ID**.